Elena, a law student, once wrote herself a strict list of AI rules and abandoned it within a week because it had little to do with how she actually studies. She would like to try again with a better starting point.

The exercise in Lesson 5 of Claude Academy's AI Fluency for Students is built for that. It helps learners develop a thoughtful, practical policy for their AI use that they will actually follow.

The exercise includes a step called Foundation Building, with an estimated time of 10 minutes. For this step, learners go offline, consider everything they have learned in the course, and jot down their initial thoughts. Elena would close her laptop, take a notebook, and spend those minutes on rough notes about her values and boundaries before shaping them into a policy.